Switching a running Claude Code session from the Anthropic API to Amazon Bedrock or Google Cloud's Agent Platform, without restarting it, could cause a 400 error in releases earlier than v2.1.302. This could happen indirectly: running `/setup-bedrock` in one window moves a session still open elsewhere to Bedrock. The session had to have used the Anthropic API already, and no gateway was needed. Restarting that session or running `/clear` in it is the fix on those releases. The error was `Extra inputs are not permitted`, naming the field `diagnostics`.